A real-estate listing site has an `async def` handler that writes property blurbs with Claude, but the client inside it is synchronous. During the move to 1.x of the `anthropic` Python SDK, a teammate added `await` to `raw.parse()` simply because the function was async, and the handler broke.

Here `raw` is the result of `.with_raw_response`, which returns the HTTP response object. Which class it is depends on the client that the accessor hangs off, and the enclosing function alone does not settle it. `AsyncAnthropic` and the other `Async*` platform clients produce an `AsyncAPIResponse`, whose body methods are awaited. A sync client produces an `APIResponse`, whose methods are called normally. A second clue sits on the request line: when the `.with_raw_response...(...)` call itself is preceded by `await`, the client is async. This handler's call has none, so `raw.parse()` stays unawaited.